CLAUDE.md, the guidance file Claude Code loads at launch, improves when each mistake Claude makes is handled as a bug report against the file. Fixing the error by hand and moving on leaves CLAUDE.md as it was. You do not need to draft the new rule yourself, either. Tell Claude directly:

```
add that to the CLAUDE.md file
```

Claude will then write the rule for you, and the file gets better each time something goes wrong.